Whether a Managed Agents session's agent may start workflow runs, and which agents a run's plan may draw on, is recorded in the session object returned by the beta Create Session call (`POST /v1/sessions`) of the Claude API. If runs are permitted, the setting shows `type: "enabled"`, lists usable saved agents under `predefined_agents`, and indicates through `inline_agents` if the plan can define new, unsaved ones. If they are not permitted, it shows `type: "disabled"`. This setting is the `workflows` member of a multiagent configuration whose type is `multiagent_20261001`.